Hoping to save time, a backend developer at a wine distributor plans to copy the demo's endpoint files wholesale into the company's new operator assistant.

The commerce-builder plugin's `/scaffold-commerce-agent` command takes another route. `storefront.py` and `merchant.py` stay in the `anthropics/commerce-agents` reference, since most of each serves the demo web apps, and the service writes its own routes:

- Session start passes the principal, the user or merchant the session acts for, to `SessionStore.start`. That is the line authentication replaces.
- Chat streams the turn's `AgentEvent`s through `to_sse`.
- Memory is added via `install_memory_routes` in `demo_common/memory.py`.
- A merchant agent also gets apply and discard routes, written as `change_action` does.

The distributor's assistant is a merchant agent, whose writes are staged changes the host applies, so it needs all four groups.